Renewal is approaching, and Hannah, who manages software licences, wants to compare Claude Code activity between premium and standard seats. So far she has copied seat assignments into a side table to label each user.

From Claude Code v2.1.317, the OpenTelemetry export supplies those labels on metrics and events when they are available. `anthropic.plan` reports `pro`, `max`, `team` or `enterprise`, and it appears only when a session uses a claude.ai sign-in. `anthropic.seat_type` reports `premium`, `standard`, `usage_based` or `other`, and it appears only when a session uses a claude.ai Team or Enterprise sign-in.

Hannah groups her usage metrics by `anthropic.seat_type` to get the comparison. Pro and Max sessions can show a plan but have no seat type, and sessions without a claude.ai sign-in or on versions before v2.1.317 show neither attribute.